An insurance-quoting tool is deployed for several customers, each on a different cloud. Its maintainer has written a separate logging wrapper around the Claude call for every deployment and would like to replace them all with one approach.

The Anthropic SDK's OpenTelemetry tracing can do that for Messages API requests. It is available, with all models, on seven platforms: the Claude API, Claude Platform on AWS, Claude Models on Google Cloud (Anthropic managed), Amazon Bedrock, Amazon Bedrock (bedrock-runtime), Claude Models on Google Cloud (Google managed), and Microsoft Foundry.

The SDK emits a span (one operation's record in a trace) for each request, inside the application. In the TypeScript codebase, the maintainer runs `npm install @anthropic-ai/sdk@latest`, registers an OpenTelemetry tracer provider before the first call, and lets the application's exporter send the spans to the team's observability platform. Each deployment on one of those seven platforms is covered for Messages API calls.